Fatima, a backend developer, added a code intelligence plugin to Claude Code, and no diagnostics reach Claude. She has been guessing at causes and wants an actual error message to work from.

Claude Code reports a language server that fails to start in two places. The first is the **Errors** tab of the `/plugin` panel, opened by typing `/plugin` inside a session. It shows the failure with its reason, such as:

```text
Executable not found in $PATH: "<binary>"
```

The second is the debug log. Running `claude --debug` logs the failure as:

```text
LSP server <name> failed to start: <reason>
```

The flag doesn't print to the terminal, so Fatima opens `~/.claude/debug/<session-id>.txt` to read it. The `Executable not found` reason points to the language server binary, which is installed separately and spawned by command name from her `PATH`.